`apiKeyHelper` is the mechanism through which Claude Code works with dynamically generated API keys. Version 0.2.74 added support for refreshing those keys, with a TTL (time to live) of 5 minutes. The release also widened what the Task tool could do, allowing it to perform writes and to run bash commands.